`global.anthropic.claude-opus-4-7` selects Claude Opus 4.7 on Amazon Bedrock (bedrock-runtime), and the shorter `anthropic.claude-opus-4-7` selects it on Amazon Bedrock. These two platforms are the exceptions among the seven that offer the model. The remaining five take the plain ID `claude-opus-4-7`:

- Claude API
- Claude Platform on AWS
- Microsoft Foundry
- Claude Models on Google Cloud (Google managed)
- Claude Models on Google Cloud (Anthropic managed)